Automatic compaction is what Claude Code does when a session approaches the limit of its context window, the finite space that holds Claude's working memory. Compaction summarizes the important details of the conversation and removes tool call results that are unnecessary, which frees up space. It starts on its own, with no command from the user. The process carries a risk: details can be lost when the earlier conversation is condensed into a summary.